A launch script for a real-estate startup's research agent dies halfway through. The agent had already been created, and the founder fears that running the script again will leave her with two copies.

Anthropic's launch-your-agent skill guards against this when building on Claude Managed Agents. It tells Claude to save every returned id into a file called `IDS.env` immediately, and to load that file in a way that exports the variables so child processes such as Python parsers and scripts can see them:

```bash
echo "AGENT_ID=..." >> IDS.env
set -a; source IDS.env; set +a
```

Each launch step then reads `IDS.env` first and skips any object that already exists. With the agent's id recorded, the failed step can be re-run without creating duplicates, and the script continues with whatever is still missing.